Rules disputes at a board-game café get settled by a TypeScript app in which Claude looks up entire rulebooks. Wanting those lookups cached, the developer assumed an edited result must be pushed back into the history by hand.

The TypeScript SDK's beta tool runner needs no such step. When `message.stop_reason === "tool_use"`, await `runner.generateToolResponse()`, confirm that `content` is not a string, and mutate the `tool_result` blocks in place. Setting `cache_control` enables prompt caching on the result.

```typescript
for await (const message of runner) {
  const toolResultMessage =
    message.stop_reason === "tool_use" ? await runner.generateToolResponse() : null;

  if (toolResultMessage && typeof toolResultMessage.content !== "string") {
    for (const block of toolResultMessage.content) {
      if (block.type === "tool_result") {
        block.cache_control = { type: "ephemeral" };
      }
    }
  }
}
```

Leave `pushMessages` out: the runner, created with `client.beta.messages.toolRunner(...)`, appends the assistant message and the mutated tool response automatically.